A print-shop developer wants customers to choose up to three ink colors by name while his Model Context Protocol (MCP) server works with hex codes. He looks for a sample to start from.

SEP-1330, created 2025-08-11, gives this JSON example of a multi-select enum with titles for elicitation, MCP's feature for asking the user for input:

```json
{
  "type": "array",
  "minItems": 1,
  "maxItems": 3,
  "items": {
    "anyOf": [
      { "const": "#FF0000", "title": "Red" },
      { "const": "#00FF00", "title": "Green" },
      { "const": "#0000FF", "title": "Blue" }
    ]
  },
  "default": ["Green"]
}
```

Two details deserve care when copying. The example uses `anyOf`, while the proposal's TypeScript type `TitledMultiSelectEnumSchema` uses `oneOf`. Its `default` also lists the title `Green`, whereas the titled single-select example defaults to a `const` value. SEP-1330 is a Final historical record, so he checks the authoritative current MCP specification.